A museum's digital team wants an agent to write catalog entries for several thousand scanned postcards over a weekend, with nobody checking in. The developer starts drafting a long step-by-step procedure, assuming that the model needs every move spelled out.

With Claude Fable 5.1, most of that procedure can be skipped. The model can run very long tasks without much guidance on methodology, especially when the goal is clear, so a plain description of a finished catalog does much of the work. On complex asynchronous workloads, meaning jobs that run while no person is around to reply, it benefits from a different kind of help: a system prompt nudge against ending its turn with work still undone. The recommended wording includes this sentence:

```text
End your turn only when the task is complete or you are blocked on input only the user can provide.
```